**The AI-first life sciences enterprise: Anthropic's six-month picture**

Anthropic ends its Enterprise AI Transformation Guide for Life Sciences with a vision titled "AI-first enterprises that reshape life sciences." The vision is a projection of what an organization could look like six months on, not a report of measured results, and it describes change in three functions.

In research, Anthropic imagines AI agents working through decades of scientific literature, synthesizing it and surfacing novel targets. The projected effect is that research teams shorten discovery timelines by months.

In regulatory affairs, the guide pictures submissions prepared in weeks where they once took quarters. The teams doing that work would rely on AI assistants that understand CFR (the Code of Federal Regulations), ICH (International Council for Harmonisation) guidelines and global requirements.

In clinical operations, the expectation is that protocol questions and safety signals get resolved in near real time.

These three changes concern speed, but Anthropic argues that "the deeper change goes beyond efficiency." In its account, AI-first organizations in life sciences get therapies to patients sooner and detect safety signals earlier. They also extract insight that has been buried in decades of clinical and real-world data. The guide adds a claim about people: such organizations free every scientist to concentrate on discovery and every regulatory team to build stronger submissions.